**`claude mcp add` with alwaysLoad: which flag?**

There isn't one. `claude mcp add` offers no flag for `alwaysLoad`, the key that makes a Claude Code session wait at startup for an HTTP or SSE MCP server. On a runner for a self-hosted environment (public beta, Team and Enterprise plans), add the server with `claude mcp add-json`, which accepts the key inside the server's JSON and writes it to `.claude.json`. In a Dockerfile:

```dockerfile
RUN claude mcp add-json core '{"type":"http","url":"https://mcp.example.com/mcp","alwaysLoad":true}' --scope user
```

Keep `--scope user`, because the default local scope writes under a per-directory key that the runner doesn't seed into sessions.